**Surprise sessions and vanished files after a long pause**

After lifting a long pause on a self-hosted Claude Managed Agents server, you might see new sessions that nobody requested and older sessions whose `/workspace` is gone. Missing files point to a session that had gone past its idle limit, which resetting the idle time before unpausing is meant to avoid. The new sessions can come from the agent's scheduled deployments, which start sessions again unless you paused or archived them first.